**OpenTelemetry tracing for Claude is stable on Microsoft Foundry, so API tracing works there, right?**

The first half is correct, but the conclusion doesn't follow. As a whole, the OpenTelemetry tracing feature is stable on seven platforms:

- Claude API
- Amazon Bedrock
- Amazon Bedrock (bedrock-runtime)
- Claude Platform on AWS
- Claude Models on Google Cloud (Anthropic managed)
- Claude Models on Google Cloud (Google managed)
- Microsoft Foundry

The feature has two parts: SDK tracing, with spans from the Anthropic SDK, and API tracing, with spans from the Claude API. API tracing is supported on only three of the seven: the Claude API, Claude Platform on AWS, and Claude Models on Google Cloud (Anthropic managed). Microsoft Foundry is not one of those three.